**Is the fraud skill in Claude for Healthcare just an LLM reading claims and guessing which look suspicious?**

No. The `fraud-detection` skill, listed for payers, performs fraud, waste and abuse (FWA) detection by combining three parts: a deterministic sweep with 22 detectors, adjudication by a large language model (LLM), and investigator packets. According to the top-level README of Anthropic's anthropics/healthcare repository, it screens a Medicare/Medicaid claims corpus and produces "ranked, fully-cited investigation referrals for an SIU / program-integrity team." The plugin is experimental, provided for evaluation against test or sandbox systems, and should not drive coverage decisions without qualified human review.